**Get Queue Statistics on Google Cloud (Anthropic managed)**

The beta Get Queue Statistics endpoint, which returns statistics about an environment's work queue, is served on Google Cloud (Anthropic managed) from `claude.googleapis.com`. The URL names the project, the `global` location and the workspace, followed by `/invoke` and the endpoint path. A gcloud access token serves as the Bearer credential.

```bash
curl https://claude.googleapis.com/v1/projects/$ANTHROPIC_GOOGLE_CLOUD_PROJECT/locations/global/workspaces/$ANTHROPIC_GOOGLE_CLOUD_WORKSPACE_ID/invoke/v1/environments/$ENVIRONMENT_ID/work/stats \
    -H 'anthropic-version: 2026-10-21' \
    -H 'anthropic-beta: managed-agents-2026-04-01' \
    -H "Authorization: Bearer $(gcloud auth application-default print-access-token)"
```